**When does `ant` want `@` before a path? I see it both with and without.**

It depends on what the field expects. In `ant`, the Claude Platform CLI, a flag that takes a file path accepts the bare path:

```bash
ant files upload --file ./report.pdf
```

The `@` prefix is for inlining a file's contents into a string-valued field of a stdin document or of a structured flag value. Put `@` in front of the path and wrap the whole thing in quotes. This beta agents command fills `system` with the text of a prompt file:

```bash
ant beta:agents create \
  --name "Researcher" --model '{id: claude-opus-5-6}' <<'YAML'
system: "@./prompts/researcher.txt"
YAML
```